**I summarize old messages and resend the last few verbatim, thinking blocks and all. Is the thinking in those recent turns always still usable?**

Not unconditionally. The pattern you describe is keep-tail compaction, a beta Messages API feature (header `compact-2026-09-04`) in which on-demand compaction summarizes the older turns and you send the most recent turns word for word after the summary block. If you send thinking blocks back on a Claude model with preserved thinking, the thinking in the kept turns stays valid only while the conditions for kept thinking hold. One of those conditions restricts where you split the history, so choose that point deliberately. Send the kept turns exactly as your history has them, thinking blocks included.